A student building a study-group app for a hackathon has an empty file and wants to know what setup comes before any code that reacts to people moving between small groups in Zoom. The breakout room example in the Zoom plugin, a partner-built Claude plugin, begins by importing `zoomSdk` from `@zoom/appssdk` and calling `zoomSdk.config()`:

```javascript
import zoomSdk from '@zoom/appssdk';

await zoomSdk.config({
  capabilities: [
    'getMeetingUUID', 'getMeetingContext',
    'onBreakoutRoomChange'
  ],
  version: '0.16'
});
```

The `capabilities` array names the three SDK features that the breakout room code uses. `getMeetingUUID` returns the current room's UUID, `getMeetingContext` supplies the context that holds `parentUUID` (the original meeting's UUID), and `onBreakoutRoomChange` is the event fired when a user moves between rooms. The example passes `version: '0.16'` and awaits the call before reading any room information.